**Capital letters or a disabled version can fail a Google Cloud key**

Typing your Anthropic organization ID with uppercase characters is enough to break verification of a customer-managed encryption key (CMEK) on Google Cloud KMS, since lowercase is required. The state of the key matters separately. If the primary version has been disabled or destroyed, the check won't pass, because only an enabled primary version is accepted. So there are two places to look on the key: its primary version, and the organization label that carries the ID.